**Seeing which API keys an organization has**

A developer who wants a programmatic inventory of an organization's Claude API keys sends an HTTP `GET` to `https://api.anthropic.com/v1/organizations/api_keys`. The answer is delivered in pages, each holding a batch of key objects. Anthropic names this operation List API Keys, writes it as `GET /v1/organizations/api_keys`, and groups it with the organization endpoints that are in beta.